If you serve Claude to customers through Claude Models on Google Cloud (Google managed), skip the standard steps for keeping safety data in your bucket or theirs, and use the Google Cloud setup steps for platforms. Serving through Amazon Bedrock likewise means a dedicated process, which handles the application as well as the setup. Both are platform-specific ways to start offering Enterprise Frontier Safeguards (EFS) to customers, a beta capability.